A spreadsheet assistant has a "show reasoning" toggle, and its developer fears that flipping it mid-conversation will change the answers or the bill. The toggle maps to `display`, a field of `thinking` in the Claude Messages API. It sets which text the thinking blocks in the response hold, and takes one of four values: `"summarized"`, `"omitted"`, `"updates"` or `"titles"`. The last two need beta headers, `thinking-display-updates-2026-08-18` and `thinking-display-titles-2026-12-01` respectively.

```json
{"thinking": {"type": "adaptive", "display": "summarized"}}
```

Changing `display` doesn't alter what Claude generates, what is billed, or the thinking block's signature. It can also change between requests, so the assistant may send `"summarized"` while the toggle is on and `"omitted"` on the next request after the user turns it off. Hiding the text saves no money, since billing stays the same.